**Member-owned plugins and withholding in the Plugins API**

A member-owned plugin in a Claude Enterprise organization cannot be withheld through the Plugins API except by deleting it with `DELETE /v1/organizations/plugins/{plugin_id}`. Even that route is open only if the plugin's marketplace is `manual`. The reversible method of setting installation settings to `not_available` applies to organization-owned plugins. A delete is permanent, and the plugin disappears for its owner as well.